Tool naming in the Python MCP Server Implementation Guide, from Anthropic's mcp-builder skill, follows snake_case: lowercase words joined by underscores. The guide asks that names of MCP (Model Context Protocol) tools be clear and action-oriented. Its three examples are "search_users", "create_project" and "get_channel_info", each of which begins with the action the tool performs.